As a request-shape capability of the Claude Messages API, a mid-conversation system message (a `role: "system"` entry appended to `messages`) is simply part of how a request is structured. It flows through the standard inference path, and nothing is stored server-side after the response. The feature is eligible for zero data retention (ZDR). That eligibility has an exception to check, because restrictions apply to Covered Models.